**Troubleshooting: a Claude Tag workspace update was rejected**

*Symptom.* A call to the Claude API's beta Update Slack Workspace endpoint, `POST /v1/organizations/claude_tag/slack_workspaces/{id}`, comes back with a 403, 404 or 409 status instead of 200.

*Find the code.* Several errors share an HTTP status, so the status alone does not identify the failure. The errors specific to this endpoint are named in the response body, in the field `error.details.error_code`. Seven codes are possible.

With HTTP 403:
- `api_key_scope_missing`
- `claude_tag_writes_not_enabled`
- `compliance_configuration_restricted`
- `organization_level_scoped_api_key_required`

With HTTP 404:
- `environment_not_found`
- `slack_channel_set_up_environment_not_found`

With HTTP 409:
- `slack_channel_set_up_settings_conflict`

*If none of these match.* Like any method of the Claude API, this one can also return the API's general HTTP errors, so a failure will not always be one of the seven listed.

*What state is the workspace in?* When the API refuses any value in the request, it stores none of the settings from that request. A request that tried to change both `enabled` and `instructions` does not leave one changed and the other not. After correcting the refused value, send the request again with every setting you meant to change. Resending only the corrected setting would leave the others unapplied, since the first attempt did not store them.